**Does Anthropic email receipts for Claude Pro, or do I have to request them each month? I can't spot any in my inbox.**

You don't have to request anything. For Claude Pro, Max, and Ultra subscriptions purchased on the web, every invoice is emailed automatically to your billing email address. Search that inbox for the subject line "Your receipt from Anthropic" to bring up earlier ones. Make sure the mailbox you search belongs to the billing email address, since that is where the invoices are sent. If you subscribed through Claude for iOS or Claude for Android, your receipts are managed in your Apple App Store or Google Play account.